The match against Anthropic's eligibility list for Enterprise Frontier Safeguards (EFS) has two outcomes for a customer who has a direct agreement with the platform. A customer on the list is eligible, so the platform can mark their user profile, and the customer has nothing to complete with Anthropic. A customer missing from the list is a question for the platform's Anthropic account team, and remains a customer without EFS until Anthropic approves them.